**Capabilities page: effect inside a session**

The **Capabilities** page of the Claude Console (platform.claude.com/settings/capabilities) is where an administrator can turn off web search or web fetch, or restrict their domains. Claude Managed Agents (beta) sessions follow these settings. A call to a tool that is turned off gives the agent an error result, and the session carries on. Where domains are restricted, each search result or fetched URL has to satisfy the organization's restrictions and the tool's own domain lists.